**If my final content block can't be cached, will automatic prompt caching on the Claude API throw an error?**

It won't. Automatic caching, enabled by the top-level `cache_control` field on a request, aims its breakpoint (the point where the cached prefix ends) at the last block. When that block isn't an eligible target, the system steps backward until it reaches the nearest block that is eligible and caches up to there. If no eligible block exists at all, the request simply goes uncached.

Both fallbacks are silent. To see what actually happened, read the response's `usage` object: `cache_creation_input_tokens` counts tokens written to the cache on this request, and `cache_read_input_tokens` counts tokens served from it.